No resources appear at all when the developer of an aquarium-care chatbot deploys her new S3 bucket: CloudFormation halts immediately and complains about `Fn::Select`. She is setting up customer-owned storage for Enterprise Frontier Safeguards (EFS, in beta), which keeps a workspace's Sealed Safety Data in a bucket in her own cloud account.

This error means that the stack's name and the `RoleDigest` value don't match. The deploy changed nothing, so the fix is to go back to the **Connect storage** dialog in the Claude Console and run its command exactly as shown, without edits.

One case is different. Had she been updating a stack with another name, she should keep that stack as it is and contact her Anthropic account team.